A user's Claude profile appears in that user's own data export, so a Primary Owner will not find profiles in the organization-wide one. What the Primary Owner of a Team or Enterprise plan does get is information on sharing activity: hearts given by users (names omitted), what the organization features, and every shared artifact's labels and Explore status. All of these come with the organization data export.